Three kinds of cloud resources can be tied to your organization: AWS accounts, Google Cloud projects and Azure subscriptions. Plan around two restrictions before you start. The same account can't be linked in two places at once, and every cloud has a ceiling on how many accounts your organization may link there. An admin does this work in Claude Platform's Verification Portal, and the results are called linked cloud accounts.